When a SQL query fails against a data warehouse, Claude can work through six categories of error to find the cause. They are dialect-related syntax errors, columns that cannot be found, comparisons between mismatched types, division by zero, column names that are ambiguous in a JOIN, and mistakes in the GROUP BY clause. This six-item debugging list comes from `sql-queries`, a skill that Anthropic ships in its Data Analyst plugin (`data@knowledge-work-plugins`), which is designed primarily for Cowork and also works in Claude Code.